**`usage.input_tokens` and total context size on the Claude API**

`usage.input_tokens` in a Claude API response excludes cached tokens, so it does not give the full context size of a request. The total is the sum of `usage.input_tokens`, `usage.cache_read_input_tokens` and `usage.cache_creation_input_tokens`, with missing values counted as 0. A plot of `input_tokens` alone shows dips that are only cache hits and have nothing to do with context management. In Python:

```python
u = response.usage
total_in = (
    u.input_tokens
    + (getattr(u, "cache_read_input_tokens", None) or 0)
    + (getattr(u, "cache_creation_input_tokens", None) or 0)
)
```